**Q: After trying the openshell-policy demo I edited `policy/`, and now `make check` fails. What's going on?**

Most likely `state/demo/` still exists. The openshell-policy demo in anthropics/claude-quickstarts never changes the tracked `policy/` tree. `make keys` copies it to `state/demo/`, and every `make` target uses that copy for as long as it exists. `make check` and `make sign` say when they are reading the copy, and they fail if `policy/` has changed since the copy was made.

Remove `state/demo/` before you start on your own profiles, the per-agent directories under `policy/profiles/`. To confirm which files are in play, run `agentpolicy status`, which prints the policy directory and the ledger it used.